**Limits on events loaded at session creation**

Marcus, a developer at a recipe publisher, wants to load a batch of editing instructions into an agent session at the moment it is created. He has two questions: how many fit, and whether one malformed instruction would leave him a half-filled session to clean up.

The relevant feature is the `initial_events` array on `sessions.create` in Claude Managed Agents (beta header `managed-agents-2026-04-01`; Python SDK `anthropic>=0.118.0`). It holds at most 50 events of two types: `user.message`, and `user.define_outcome`, which is used for grading work against a rubric. Only one `user.define_outcome` is allowed per create. The events are processed in order, so Marcus should list his instructions in the sequence he wants them handled.

Validation is all-or-nothing. If any single event fails, no session is created at all, so there is no partial session to tidy. He corrects the bad event and sends the create call again.